A job-advert writer on the Claude API shows an odd pattern. The cases used for prompt tuning (train) improved nicely, while the cases kept aside for checking (held-out) did not move. Looking back, the developer remembers building the train slice from the cases that scored lowest in the baseline run.

That selection explains the pattern through regression to the mean. Cases picked for low baseline scores "improve" on a re-run by chance alone, whether or not the prompt got better. A healthy train gain alongside a flat held-out set is the recognizable symptom. The remedy is to draw the split at random, stratified by `tags[0]` (the first tag on each case), and never by baseline score. She should also check that the train and test baseline means agree within noise, and re-draw before round 1 if they do not.